Removing busy work from knowledge work so that people have time for more valuable activities is the goal Notion states for its AI work. The wording, to "automate busy work out of knowledge work and free up humans so they can do more high-value activities," comes from Simon Last, a co-founder of Notion who heads its AI efforts, as quoted in Anthropic's customer case study about the company.